An agent, in applications built with the Claude API, is a design in which Claude receives a goal and a set of tools and works out the steps itself. It is the better choice when you are not sure which steps a task will require. Its counterpart is the structured workflow, a sequence of steps that the developer lays out in advance. A workflow is the right pick when you already know the exact steps needed to complete the task.